**Claude Fable 5: does default effort actually beat `medium`?**

Not measurably, on the four benchmarks where Anthropic reported this comparison together: WideSearch, DeepWideSearch, BrowseComp and GDPval. Effort is a per-request setting that trades cost for intelligence, and on each of those four, running Claude Fable 5 at its default effort bought nothing measurable over `medium`. The `medium` setting matched the default's accuracy at about 70% to 87% of its cost. The finding covers Claude Fable 5 on those four benchmarks, so it doesn't automatically carry over to other models or other kinds of work. Many benchmarks Anthropic used are also public, so test both settings on your own tasks before switching.